**A job finished, then the next request failed. Is its result gone?**

*Using Anthropic's example Python loop for async tools on the Claude Messages API. One test run had completed and another was still going when a request failed for good. What happened to each?*

The loop's `finally` block handles both. It runs however the loop stops, including after a failed request or an error during a wait.

The completed run's final result, which the loop never sent, is added to `messages`, so it isn't lost. For the run still in progress, the block stops the work and ends the call with a `failed` result in `messages`. No request is needed for these stored results, since they take effect the next time you send the conversation.